**Q: Every entry in my Claude Code `marketplace.json` begins with `./plugins/`. Can I set that prefix once and just write the folder name?**

Yes. Set `metadata.pluginRoot` to the shared directory:

```json
"metadata": { "pluginRoot": "./plugins" }
```

Entries can then use a bare name, which is a single directory name with no `/`:

```json
{ "name": "formatter", "source": "formatter" }
```

Claude Code resolves that to `./plugins/formatter`. Three limits apply. `metadata.pluginRoot` must itself be a relative path inside the marketplace. It has no effect on a value that already starts with `./`, so existing entries keep resolving from the marketplace root. A value containing a slash, such as `team-a/formatter`, isn't a bare name and still needs the `./` prefix.